`timeout`, `internal_error` and `memory_store_org_limit_exceeded` are among the `error.type` values that a dream can report. A dream is a research-preview job in Claude Managed Agents whose pipeline reorganizes a memory store. `timeout` means that pipeline exceeded its runtime budget. `internal_error` stands for an unclassified pipeline failure. `memory_store_org_limit_exceeded` means your organization hit its memory-store cap while the pipeline was provisioning working storage. Other values are possible, because the documented set of dream errors is non-exhaustive.